**Q: I added one big project from the Claude Science app and now I see several in Claude, one with "(more files)" stuck on the name. Did I import it twice by accident?**

Most likely not. When a project from the standalone Claude Science app holds more than about 2,000 files or 10 GB, it may be split into several projects on the way into Claude. The extra pieces carry "(older chats)" or "(more files)" after the original name, which matches what you're seeing.

As for project type, whatever you add from the app turns into a classic project in Claude, and you can use Claude Science inside it.